**Type definitions for a home-repair advice app**

Before launching a home-repair advice app, a developer writes out every kind of content the app might receive from the Claude API. The app asks Claude to reason about a leaking faucet or a tripped breaker before it answers, so the developer adds one extra case labeled "reasoning" and considers the list finished.

That list is one case short. With Claude's thinking feature, a response can hold two kinds of thinking-related blocks: thinking blocks and redacted thinking blocks. Response-handling code that knows only about thinking blocks has no branch ready when a redacted thinking block turns up. The developer should define both kinds and decide what the app does with each one. Anthropic describes the two together in its Thinking blocks reference for the Claude API, which also explains how they stream and how an application sends them back.